Photo Album Builder is a plugin made by MegaScenes. It appears in the Claude plugin marketplace on claude.com, where its listing carries the "Anthropic verified" label. MegaScenes describes the plugin as a way to select photos from a library and export them as a single finished album sheet, which is saved in the user's MegaScenes account.